A new operations lead at a design agency inherits a company-built add-on and can't tell who is supposed to have it. Some colleagues see it in claude.ai, others don't, and the person who set it up left no notes.

In the organization Plugins API, the answer lives in a Plugin's installation settings, which say which members the Plugin is for. The endpoint List Plugin Installation Settings reads them:

```
GET /v1/organizations/plugins/{plugin_id}/installation_settings
```

The results come most recently created first, so the newest setting is at the top. The endpoint covers organization-owned Plugins, which fits here because the agency owns this one. The lead substitutes the Plugin's ID for `{plugin_id}`. Each setting is made either for the whole organization or for one RBAC Group, and the list shows which of those have been set.